**Q: Am I right that each worker in a math-proof siege run starts cold, without seeing what the other workers wrote?**

Yes. In the siege skill of the math-proof plugin for Claude Code, each question goes to a fresh worker that sees only two things: that question and the problem statement. The judge, the sub-agent that plans each round, writes these questions to be self-contained, and the skill's steps call them queries.

Three settings shape the loop. MAX_ROUNDS caps how many rounds the problem gets. WAVE caps how many queries the judge may write in a round, and that cap applies before round ESC_ROUND, the escalation round, which is 4 unless the invoking message overrides it.